You can watch an agent's progress and send it a message from a web page on self-hosted Claude Managed Agents. First the Docker Compose stack must be running with the release's mock sign-in provider, and your browser must be on the machine hosting it. The demo administrator account is **alice**, offered after you click **Continue with SSO**. Once signed in, the sidebar's **Sessions** entry leads to the session. This interface is the server's console, at `http://127.0.0.1:8400/`.